`transcript_page_read_limit_exceeded` and `api_key_not_restricted_to_organization` are codes that a Compliance API 400 Bad Request can carry in `error.details.error_code`, and each changes the fix. The first says a page of a session's transcript is too large to read, and the same request must not be resent. The second calls for creating a new key. Other 400s are handled by fixing the request, or by enabling the Compliance API if the message says it is not enabled, and resending.